**Keeping a record of whom a platform serves**

A platform built on the Claude API serves other parties through it. Two examples are a person who uses the platform's product and a company that gets Claude access resold by the platform. The beta Claude API keeps a record for such an entity, called a user profile. In the API's types this record is the `BetaUserProfile` object, and a response can be recognized as one by its `type` field, whose value is `"user_profile"`.